# Worked example: push delivery from a local server, through a restart

A desktop agent host runs a local Model Context Protocol (MCP) server over stdio and wants to hear about repository pushes. It uses MCP Events, the Beta extension for subscribing to upstream events.

**Negotiation.** The server's `server/discover` capabilities include this identifier:

```
io.modelcontextprotocol/events
```

That tells the host that the extension is available. Declaring the same identifier in the host's per-request capabilities is optional, and this host does so.

**Opening the stream.** The event type for repository pushes lists push among its delivery modes. Push suits local (stdio) servers and clients that stay connected, and both descriptions apply here. The host sends an `events/stream` request for that event name, with arguments that pick out one repository, and holds the request open. It has no earlier position, so its cursor is `null`, which means "start from now".

**Receiving.** A developer pushes a commit. The server delivers the event as a notification on the long-lived `events/stream` request. The host stores the event's cursor, a marker of its position in the stream.

**Restarting.** The host shuts down for an update, and two more commits are pushed in the meantime. On startup it resubscribes with the stored cursor in place of `null`. One of two things follows:

- The server can serve from that position, and delivery resumes there, including the two pushes from the gap.
- The server can't serve from that position, and it responds with `truncated: true`. The host now knows that events were skipped and doesn't treat its record as complete.

Resuming this way assumes that the event type supports replay, which is optional. For an event type with no addressable history, the server returns `cursor: null`, and the client always starts from now.